Tool use on the Claude API generates billable tokens from four sources:

- the `tools` parameter, which holds tool names, descriptions and schemas
- `tool_use` content blocks, found in both requests and responses
- `tool_result` content blocks, found in requests
- a special system prompt that enables tool use, which the API includes automatically when `tools` is used

All four add to the normal input and output tokens that determine the cost of the request.